**Q: I've got a big project with lots of steps and several different requirements, and I really don't want to babysit the model at every turn. Which Claude model can I hand it to and mostly leave alone?**

Claude Opus is the one to use for that. Opus excels at working independently on complex projects for extended periods. It can manage multi-step processes and navigate different requirements without much human intervention, which matches what you describe. Among Claude's three model families (Opus, Sonnet and Haiku), Opus has the highest intelligence and is designed for sophisticated reasoning and planning. Plan for the trade-off, though: it has moderate latency and a higher cost.